**I know `cache_control` well. Where does the breakpoint land when I set `caching` on the advisor tool, and how do I move it?**

You don't place it or move it. On content blocks, `cache_control` marks a breakpoint. The `caching` object on the Claude Messages API advisor tool (beta, header `advisor-tool-2026-03-01`) marks no position at all. It simply switches prompt caching on or off for the transcript read by the advisor, the model that your executor model consults for guidance.

```json
{
  "type": "advisor_20260301",
  "name": "advisor",
  "model": "claude-opus-4-8",
  "caching": {"type": "ephemeral", "ttl": "1h"}
}
```

Once it is on, the server picks the cache boundaries. Your choices are whether to supply the object or leave the default `null`, and whether `ttl` is `"5m"` or `"1h"`.